To match a prior authorization request against policy criteria, Anthropic's prior-auth skill in the anthropics/healthcare repository needs each diagnosis code's description, billable status and chapter info. Claude is told to obtain them in two stages: a single `icd10_validate(codes=[...])` call covering all the codes, followed by one `icd10_get_details(code="...")` call per code, with those per-code calls allowed to run in parallel. These two tools, together with a third named `icd10_search_codes(...)`, come from the ICD-10 MCP Connector.